A person who has an MCP server running locally and wants to use it with Claude can turn to Claude Desktop, which supports local MCP servers. Such servers follow MCP, an open standard. For a first setup, the Claude Help Center article to read is "Getting Started with Local MCP Servers on Claude Desktop"; deploying enterprise-grade MCP servers through desktop extensions is covered in a different article.